Fatima, a contractor who has just joined a logistics company, tries to enter settings for a Claude Code add-on she used at her last job. The command refuses her values, and she suspects a typo.

The cause may be her new organization's policy. Claude Code 2.1.337 changed three commands to refuse options for a plugin that the user's organization blocks:

- `claude plugin configure`
- `claude plugin install --config`
- `/plugin install`

The first two run from the shell, and the third is typed inside a session. Because all three apply the same rule, switching from one to another does not get the options accepted. If the logistics company blocks that plugin, none of these commands will take Fatima's options for it.